A turn span, in the OpenTelemetry data of a Claude Managed Agents session with async tools, covers one period of the `running` status. It doesn't necessarily cover a whole turn. A turn that goes idle at `requires_action` has more than one period of `running`, and so it has more than one turn span. Managed Agents is in beta under the `managed-agents-2026-04-01` header.